**The deprecated name for Claude Code's `--cloud` flag**

Claude Code's `--cloud` flag has a second name that still stands for it but is marked as deprecated. That name is `--remote`, and it aliases `--cloud` in the existing-session form too. A script containing the first line below can use the second instead, which avoids the deprecated spelling:

```bash
claude --remote "Fix the login bug"
claude --cloud "Fix the login bug"
```